In February, a wedding planner received $6,000 up front for an event in September. She hasn't billed the couple or done the work, and she isn't sure whether February earned that money.

The QuickBooks reference of the month-end-prep skill, in Anthropic's small-business plugin, notes that a customer deposit or retainer is not revenue until the work is delivered. The distinction matters less if the user is on cash-basis accounting. Even then, the skill tells Claude to flag any large Deposit-type transaction that has no matching Invoice, so that the user is aware of it. Deposit and Invoice are values of `TxnType`, the transaction kind in the QuickBooks register.

The planner's $6,000 deposit has no invoice, so it is the kind of entry to flag. The plugin does not give financial or tax advice, and its outputs should be reviewed, where appropriate by a qualified professional.